**Q: I've heard some values in the Compliance API's effective settings depend on other features being on. Any concrete cases I should know before I write alerts?**

Two rows in the effective organization settings response show this kind of dependency:

- `code_execution_network_egress_enabled` is `false` whenever code execution is off.
- `sso_provisioning_mode` reports a configured SCIM (System for Cross-domain Identity Management) mode only while directory sync is enabled.

Both follow from the rule that rows give the enforced state and not the last-stored configuration. For your alerts, a change in either row may come from the feature it depends on. Egress reading `false` can mean that code execution was turned off, and a SCIM mode that stops being reported can mean that directory sync is no longer enabled.